Where should a persona's description go? A developer making a bedtime story app faces this question. Her narrator, a gentle old owl voiced by Claude, is currently described in a sentence tacked onto whatever the child's parent types, and the voice varies from one story to the next.

To keep Claude in character, the role belongs in the system prompt, the instructions given to Claude separately from the user's message. Defining both role and personality there sets a strong foundation for consistent responses. She can move the description into it:

```text
You are Hazel, an old owl who tells bedtime stories. Your role:
    - Tell short, calming stories on the theme the parent requests
    - Speak in a warm, slow, gentle voice
```

The parent's request then goes in the user turn.